The Notebook from the closed Claude Science desktop app has an alternative in Claude Science in Claude. Once Claude has run code, select the book icon at the top of the chat, and you will see each step. This view does not let you edit code or run it. You can, however, download it for Jupyter.